**Step-by-step compliance configuration is product documentation**

Instructions that walk through configuring one host application, one cloud platform or one institution's setup for compliance count as that product's own documentation, not as work on the Model Context Protocol (MCP). For this reason, such product-specific compliance guides appear on the out-of-scope list of the MCP Financial Services Interest Group (FSIG), the Interest Group for participants from regulated financial institutions.